A data analyst is preparing a chart of what fills his Claude API agent's context. He has character counts for each category of content, but his home-made token figures do not add up to the total that the API reports. The Claude Cookbook's context engineering notebook resolves this in two steps. It first estimates tokens per category roughly as characters divided by 4, then multiplies each estimate by `api_total / total_est` so that the sum agrees with the context size from API usage. In this Python example, `buckets` maps each category to a list of character lengths, and `api_total` is the reported context size:

```python
estimates = {k: sum(v) // 4 for k, v in buckets.items() if v}
total_est = sum(estimates.values())
scale = api_total / total_est if total_est else 1.0
for label, tokens in estimates.items():
    print(label, int(tokens * scale))
```

The proportions stay meaningful, though each category's figure remains an approximation.